The smallest-possible-edit rule of the policy-redraft skill, in the regulatory-legal plugin of anthropics/claude-for-legal, sets an order of preference for redlines: strike a word before a sentence, a sentence before a paragraph, and a paragraph before a section. Claude is to touch only the sections affected by the gap and must not restyle the policy. Every change in the markup also carries an inline comment explaining why it was made.